**I was planning to use `rate_limits` on our Claude apps gateway to slow down developers who send too many prompts. That's what it's for, right?**

No, `rate_limits` won't throttle prompts. That setting configures the per-IP rate limits that Claude apps gateway applies on its device-grant endpoints, which are the endpoints Claude Code uses for sign-in when a developer types a `user_code` into the `/device` verification page. The limits help the sign-in flow resist brute-force guessing of that code. They cover only the sign-in flow and don't apply to inference, so the model requests that a signed-in developer sends through the gateway to your upstream aren't counted against them. Size the values for your sign-in traffic, particularly in a large rollout.